For workload authorization grants on self-hosted Claude Managed Agents, `client_id` carries the OAuth client ID that an authorization server has registered. It belongs in that authorization server's entry under `agent_identity.wag.authorization_servers`, has no default, and is needed only when the authorization server requires a registered client. No client secret accompanies it. The client is authenticated instead by the agent identity signing key, the key that signs agent tokens and that is configured through `agent_identity.key_file`, `agent_identity.key_secret`, or `agent_identity.kms_key`.